A homework-help bot adds a short nudge such as "explain it more simply" after a calculator tool is called. The developer appends only the nudge, then finds that the calculation never appears in the conversation history.

The bot uses the tool runner, the beta Claude SDK helper that normally appends Claude's message and the tool results after each tool-call turn. Modifying the runner's messages in the loop body takes over history for that iteration. The runner then appends neither the assistant message nor the tool results from the turn, and keeping the conversation valid becomes the developer's job. For the turn to count, both pieces must be appended by hand. In Python, on a turn whose stop reason is `tool_use`:

```python
tool_response = runner.generate_tool_call_response()
if tool_response is not None:
    runner.append_messages(
        message,
        tool_response,
        {"role": "user", "content": "Explain it more simply."},
    )
```